**I assumed `helm upgrade` stays on whatever chart version I installed. Do I really need the version flag for MCP Tunnels?**

Yes, include `--version` on every `helm upgrade` of the MCP Tunnels chart (MCP Tunnels is in private beta). If the flag is missing, Helm fetches the newest chart version from the registry, and that may differ from the one whose rendered manifests you reviewed. Pin it explicitly:

```shell
helm upgrade mcp-tunnel \
  oci://us-docker.pkg.dev/anthropic-public-registry/charts/mcp-tunnel \
  --version 0.1.0 \
  -n mcp-tunnel \
  -f values.yaml
```

The rule covers both ordinary config changes and upgrades that rotate the tunnel token.